On Friday afternoon, Graham connected his nonprofit's directory groups to roles in Claude and ended up with only User permissions. The contractor who manages the Identity Provider is away until Monday, but a colleague still holds the Owner role.

Graham had enabled group mappings, which assign roles by Identity Provider group under just-in-time (JIT) or SCIM provisioning, without being in a group mapped to Admin or Owner, so he was downgraded. One fix takes place entirely inside the product: another Admin or Owner of the organization reinstates the role. Graham contacts his colleague, who opens Organization settings > Organization in Claude and changes his role back to Admin or Owner. In a Claude Console organization, the other Admin goes to Settings > Members instead. The alternative fix is made in the Identity Provider, by assigning himself to a group that maps to an Admin or Owner role.